# What `messages` looks like after one orchestrated turn

A good way to learn Anthropic's Python orchestration mode example (Claude API, `claude-opus-5-6`) is to read the history that `ModeAgent.turn()` leaves behind. The mode is a session switch that grants consent to fan work out to subagents. One possible first turn produces this order:

```
user       "Map the modules in this repository."
system     MODE_ENTER
assistant  tool_use: bash
user       tool_result
assistant  tool_use: Workflow
user       tool_result
assistant  final text
```

**The system entry.** It is a mid-conversation system message, `{"role": "system", "content": ...}`, a feature limited to certain models and platforms. It comes after the user message because a system message must follow a user turn, and appending there leaves earlier cached bytes unchanged. `MODE_ENTER` carries the full mode text. Later turns may carry `MODE_REFRESH`, a single line due every `TURNS_BETWEEN_REFRESHERS` user turns while the mode stays on, or `MODE_EXIT` once it is turned off. Entry text and refreshers both restart the count.

**The assistant entries.** Every response's `content` is appended. A `pause_turn` stop reason just sends the loop around again.

**The tool results.** Calls are routed by name: `Workflow` to `run_workflow(self.model, block.input.get("subtasks", []))`, which runs the fan-out; `bash` to `handle_bash_block`; anything else to an error. Results for one response share one user message, each shaped like this:

```python
{"type": "tool_result", "tool_use_id": block.id, "content": output, "is_error": is_error}
```

The bash handler runs model-written commands on your machine unsandboxed, so choose a directory you are comfortable exposing.

**The ending.** The joined text blocks are returned when a response has no `tool_use` block or stops for a reason other than `tool_use` or `max_tokens`. `MAX_MAIN_TURNS` caps the iterations.